Send mode of the takedown skill, invoked as `/ip-legal:takedown --send` in the ip-legal plugin of Anthropic's claude-for-legal repository, drafts a DMCA takedown notice under §512(c)(3). The skill instructs Claude to display the notice as plain text in chat and revise it with the user before anything is committed to disk. The finished draft is then written to this path:

```
<matter-folder>/takedown/<slug>/notice-v<N>.md
```

A .docx file may be produced instead when the service provider accepts that format, although most providers take pasted text or a web-form submission.